**Worked example: two firms, the same headcount**

Consider two hypothetical investment firms that have each given the same number of analysts access to Claude.

At Firm A, analysts prompt Claude one task at a time, and the team's best methods have not been written down. At Firm B, those methods are recorded where everyone can run them, Claude can read and write the team's systems, and it is trusted to finish more of the work.

Anthropic's guide "The AI Investment Firm" says that firms with equal access can see different results, and it gives the reason: an analyst's return from Claude depends on what the firm has built around it. The guide lists the systems Claude can read and write, the share of the work it is trusted to finish, and whether the best methods are written down for everyone to run. Firm B is ahead on all three.

Anthropic's observation from the deployments it sees points the same way. More access and trust let Claude take on more complex work, and impact grows with that complexity. By that reasoning, Firm B would be expected to get more from Claude than Firm A.

Greater trust at Firm B does not remove the human check. Throughout the guide, each example rests on the assumption that a person reviews and approves the work before it reaches a client, is filed, or is acted on.